`anthropic-version` is an optional string header accepted by the Claude API's Get Compliance Settings endpoint, `GET /v1/organizations/compliance_settings`, which reports whether the Compliance API is enabled for an organization. Anthropic's example requests for this endpoint, both for `api.anthropic.com` and for Claude Platform on AWS, set it to `2026-10-21`:

```bash
-H 'anthropic-version: 2026-10-21'
```